A news aggregator is midway through an upgrade on Claude Models on Google Cloud (Anthropic managed). Half of its article digests now come from Claude Opus 5.6 and half still come from Claude Opus 5.5, all with `speed: "fast"`. The capacity spreadsheet has one column per model, as if each brought its own allowance.

That spreadsheet overstates the room available. The setting enables fast mode, which has a dedicated rate limit separate from standard rate limits. Claude Opus 5.6 and Claude Opus 5.5 share one fast mode rate limit on platforms where both models have fast mode. Tokens used by either model draw on the same allowance.

The team should merge the two columns and plan for the combined fast traffic. If the total exceeds the shared limit, the API returns a `429` error with a `retry-after` header that says when capacity is available.